Logs from a coding agent show the delegating model, Claude Fable 5.1, doing nothing for as long as each subagent (an agent handling delegated work) is running. If the agent's design compels that pause after every delegation, it is giving up a lower average completion time on coding tasks. Claude Fable 5.1 will often wait anyway, so some pauses will remain. The fix is to let the lead agent keep working while subagents run.